**Five minutes of reuse for a hook's decision**

Five minutes, or 300 seconds, is how long one example Claude Code hook reuses an earlier decision for the same file path. The decision lives in `/tmp/hook-cache-$cache_key`, where the key is an `md5sum` hash of the path. The script gets the file's age from `stat -f%m`, or from `stat -c%Y` if the first form fails; a fresh entry is printed before `exit 0`. With no fresh entry, validation runs and its outcome is stored:

```bash
# Perform validation
result='{"decision": "approve"}'

# Cache result
echo "$result" > "$cache_file"
echo "$result"
```

This is the "Caching Validation Results" pattern in the plugin-dev toolkit's "Advanced Hook Use Cases" reference.